# How to attribute agent activity to end users in the Python Claude Agent SDK

The Claude Agent SDK runs the Claude Code CLI as a child process, and the CLI exports OpenTelemetry data to your collector. Every event carries identity attributes taken from the credential the CLI uses to call Anthropic. In a deployment that serves many end users, that credential belongs to your service, so the attributes do not say which end user the agent acted for. These steps add that information.

**1. Choose the attributes.** Resource attributes are key-value pairs applied to the telemetry an agent emits. They are set through the `OTEL_RESOURCE_ATTRIBUTES` environment variable. `enduser.id` and `tenant.id` cover the requesting user and tenant.

**2. Percent-encode the values.** The variable reserves commas, spaces, and equals signs, so pass each ID through `quote` before interpolating it.

**3. Build the options for each `query()` call.** Here `request` is the incoming request object from your web framework.

```python
from urllib.parse import quote

options = ClaudeAgentOptions(
    env={
        # ... exporter configuration ...
        "OTEL_RESOURCE_ATTRIBUTES": f"enduser.id={quote(request.user_id)},tenant.id={quote(request.tenant_id)}",
    },
)
```

Every span and event from that one request now names the user and tenant.

**4. Use the audit events.** With identity attached, these events form a per-user audit trail that you can forward to a Security Information and Event Management (SIEM) platform:

- `tool_decision` and `tool_result` record allowed and denied tool calls and their results, apart from some refused calls.
- `mcp_server_connection` records MCP server connections and connection failures.
- `permission_mode_changed` records permission mode changes made with `set_permission_mode()` in Python or `setPermissionMode()` in TypeScript.